An administrator at a camping-gear rental shop reports that the account-wide switch for AWS identity tokens is on. The developer of the packing-list generator, a Lambda function, asks whether anything else is needed on the AWS side before it can call Claude.

A role permission is still required. With Workload Identity Federation, the function obtains an AWS-signed token from STS `GetWebIdentityToken` and exchanges it for Claude API access. Enabling outbound web identity federation covers the account, but the workload's own IAM role must also be allowed the action `sts:GetWebIdentityToken`, with `"Resource": "*"`. This policy grants it:

```json
{
  "Version": "2012-10-17",
  "Statement": [
    {
      "Effect": "Allow",
      "Action": ["sts:GetWebIdentityToken"],
      "Resource": "*"
    }
  ]
}
```

It is attached to the role that the function runs as. An EC2 instance or an ECS task gets the same policy on its own role.